`client.beta.sessions.events.toolRunner`, the session tool runner, is one of two ways for a TypeScript client to handle custom tools in Claude Managed Agents (beta). It runs the custom tool calls that are allowed, sends their results and reconnects. It sends no confirmations and does not show the agent's messages, so it operates beside an event loop that you write. The alternative leaves the runner out: your own streaming loop does everything, including executing each allowed tool and sending its `user.custom_tool_result` event.